**What makes a Slack GIF file smaller, and how long an emoji should run**

Two settings shrink a Slack GIF's file size: dropping the frame rate toward the low end of 10-30 frames per second, and cutting the palette toward the low end of 48-128 colors. An animation intended as an emoji should also last less than 3 seconds. These ranges and the emoji time limit are the parameters listed in slack-gif-creator, the skill for Slack-optimized animated GIFs in Anthropic's anthropics/skills GitHub repository.